**`/model`, `--model` and `ANTHROPIC_MODEL` in Claude Code**

`/model`, `--model` and `ANTHROPIC_MODEL` are the three ways to change which Claude model Claude Code uses. `/model` is a command typed inside a running session, and it switches the model instantly. `--model` is a flag passed when launching Claude Code from a terminal, and it applies to that one session. `ANTHROPIC_MODEL` is an environment variable, added to a shell config file, that sets a permanent default model for terminal sessions.

```bash
claude --model claude-opus-5-5
echo 'export ANTHROPIC_MODEL="claude-opus-5-5"' >> ~/.zshrc
```